**Where would I see Anthropic reading from or writing to our own Amazon S3 bucket? We brought our own storage with Enterprise Frontier Safeguards on Claude Platform.**

Look in AWS CloudTrail in your own AWS account. That is the place to find what is recorded about Anthropic's calls to the bucket.

With customer-owned storage, Anthropic's systems write your Sealed Safety Data to the bucket and read it back to run automated safety monitoring. Access Transparency, the feature that puts `anthropic_access` events in your Compliance API Activity Feed when someone at Anthropic views your data, currently keeps no record for data in customer-owned storage on Claude Platform. An empty Activity Feed result therefore tells you nothing about the bucket.